Walter, a retired teacher, wants to mail a quilt to his granddaughter at college. His neighbor sells vintage records online and ships every day, and Walter assumes that the tool she uses is only for businesses like hers.

The Claude marketplace listing for the Shippo plugin names both kinds of people. Its wording is: "Whether you run a store or just need to send a package, Shippo turns a pile of carrier accounts into one simple conversation." Carriers are delivery companies such as USPS, UPS, FedEx and DHL. So the listing presents Shippo as suited to the record seller with her many accounts and also to Walter with his single box. Both would use it the same way, by asking in plain language inside Claude to compare rates, buy a label, confirm an address or check a delivery status.